The system card for Claude Fable 5 and Claude Mythos 5 is a single Anthropic document that covers both models. It reports their safety evaluations and the deployment decisions made for them. Claude Mythos 5 is the same model as Claude Fable 5, offered for defensive cybersecurity work to organizations verified through Anthropic's verification programs. A reader researching either model name consults this one shared card.